Reviewing a pull request, a team lead notices two things in a desktop agent's settings: most actions have no entry at all, and one entry is spelled `tripleclick`. He wonders which of the two is a problem.

Only the second one is. In the Claude Messages API, `ComputerToolsetConfigs` holds per-member configuration for `computer_toolset_20260801`, keyed by member name. Every member tool is an accepted key, and a member's defaults apply wherever its key is absent, so leaving most members out is fine. Unknown keys, however, are rejected, because the field set is this toolset version's complete member set. The member's `tool_use` blocks carry the name `triple_click`, so `tripleclick` matches no member and would be rejected. Renaming the key to `triple_click` fixes it.